# The credential lifecycle of Claude Code on Google Cloud's Agent Platform

When Claude Code runs on Google Cloud's Agent Platform, formerly Vertex AI, it authenticates with standard Google Cloud authentication. One visible consequence is that the `/logout` command is unavailable, because Google Cloud credentials handle authentication.

Certificate-based setups follow the same path. X.509 certificate-based Workload Identity Federation works through the Application Default Credentials chain, and `GOOGLE_APPLICATION_CREDENTIALS` holds the path of the credential configuration file.

Expired credentials can be renewed automatically with the `gcpAuthRefresh` setting, placed in a settings file such as `~/.claude/settings.json`:

```json
{
  "gcpAuthRefresh": "gcloud auth application-default login"
}
```

A refresh unfolds in stages. Claude Code notices that the credentials are expired or cannot be loaded, and it verifies this by asking for an access token with them. If they still work, the command is not run. If five seconds pass without the check finishing, the command is skipped as well and waits until a request fails with a credential error. When the command does run, Claude Code obtains the new credentials and then retries the request.

Two limits shape the choice of command. Output is shown to the user, but interactive input can't be sent to the command, which is why a flow that prints a URL and finishes in the browser works well. The command also times out after three minutes if authentication is incomplete.

A `gcpAuthRefresh` value in project settings, such as `.claude/settings.json`, follows the workspace trust rule that governs hooks in settings files. That rule includes `-p` sessions in folders that were never trusted.